# How to Download a Code Artifact and Then Delete It with the Claude Compliance API

The Claude Compliance API's Apps endpoints can list Code Artifacts, return their content and delete them. These steps keep a copy of an Artifact's current content before removing it. The order matters because deletion is permanent.

**1. List the Artifacts.** The List Code Artifacts endpoint returns Artifacts owned by organizations under the parent organization.

```
GET /v1/compliance/apps/code/artifacts
```

**2. Fetch the current content.** Call Download Code Artifact Content, replacing `{artifact_id}` with the Artifact's identifier.

```
GET /v1/compliance/apps/code/artifacts/{artifact_id}/content
```

The response body is the Artifact's current content. It arrives as a stream of chunks and carries no `Content-Length`, so a client cannot take the size from that header.

**3. Check the scope before deleting.** Delete Code Artifact removes the Code Artifact and all of its versions, and this destructive operation cannot be undone. Step 2 retrieved only the current content. Any individual version worth keeping can be downloaded first through Download Code Artifact Version Content:

```
GET /v1/compliance/apps/code/artifacts/{artifact_id}/versions/{version_id}
```

**4. Send the deletion.** The path ends at the Artifact's identifier, with no `/content` suffix.

```
DELETE /v1/compliance/apps/code/artifacts/{artifact_id}
```

**5. Read the response correctly.** A 200 status from this endpoint reports two things: the deletion is initiated, and the Artifact is claimed. It does not report that the content has already been removed, since content removal completes asynchronously.